**Q: I remember that you link your internal org after EFS approval. Same procedure on Claude Platform on AWS?**

No, that linking step is the Claude Platform procedure. On Claude Platform on AWS, and also on Claude Models on Google Cloud (Anthropic managed), a company that serves customers from a separate organization applies for Enterprise Frontier Safeguards (EFS, in beta) from that customer-serving organization. To use EFS in the internal organization, contact your account team. Do that instead of opening the Verification Portal, Anthropic's site for applying to programs, from the internal organization.